Section 9.4.6 of the FDA clinical protocol template, in the clinical-trial-protocol skill of Anthropic's anthropics/healthcare repository, sets two conditional requirements. If statistical rules will be used to halt enrollment into all or a portion of the study (e.g., for safety or futility), the protocol should describe the statistical techniques and their operating characteristics. If formal interim analyses will be performed, it should "provide unambiguous and complete instructions so that an independent statistician could perform the analyses."